**Q: My `McpServer` has its tools registered. How do I expose it through Express?**

The TypeScript scaffold in the `build-mcp-server` skill, from the mcp-server-dev plugin, uses one `POST /mcp` route in stateless mode, which means a new transport is created for every request:

```typescript
const app = express();
app.use(express.json());

app.post("/mcp", async (req, res) => {
  const transport = new StreamableHTTPServerTransport({
    sessionIdGenerator: undefined, // stateless
  });
  res.on("close", () => transport.close());
  await server.connect(transport);
  await transport.handleRequest(req, res, req.body);
});

app.listen(process.env.PORT ?? 3000);
```

Setting `sessionIdGenerator` to `undefined` selects stateless mode. The handler closes the transport when the response closes, connects `server` (your `McpServer`) to the transport, and passes `req`, `res` and the parsed `req.body` to `handleRequest`. The app listens on the `PORT` environment variable and falls back to 3000.